**How to Audit CLAUDE.md Files with the CLAUDE.md Management Plugin**

CLAUDE.md files hold project memory, the context Claude uses when working in a repository. The CLAUDE.md Management plugin includes an audit skill, claude-md-improver, that checks the quality of those files. These steps follow one audit from request to approval.

1. **Ask for the audit in plain words.** Either of these phrases triggers the skill:

```
audit my CLAUDE.md files
```

```
check if my CLAUDE.md is up to date
```

2. **Let the skill scan the repository.** It looks for all CLAUDE.md files in the repository and evaluates them against its quality criteria, which are commands, architecture, gotchas and conciseness.

3. **Read the quality report.** After the evaluation, claude-md-improver generates a detailed report that includes scores and grades.

4. **Look at the proposed additions.** The skill next suggests targeted additions, and it bases them on the gaps that it discovered during the audit.

5. **Approve what should go in.** The plugin presents proposed changes as diffs, a format that shows the difference between a file's current text and its revised text. A change is applied only with the user's approval, so the files stay as they are until that approval is given.